# Migrating an existing Claude sign-in button to a pushed request

Suppose your Python back end starts Sign in with Claude by placing `state`, `nonce`, `scope`, `redirect_uri` and the code challenge in the authorization URL. To take them out of the browser, move to a pushed authorization request (PAR), in which the server sends them to `auth.claude.com` and receives a short-lived `request_uri`. Sign in with Claude is a Beta Service that can change and might not be suitable for production use.

**Change 1: post the values as JSON.** Generate them on every click, then send them with httpx to `POST https://auth.claude.com/v1/oauth/par`. Here `AUTH` is `https://auth.claude.com`.

```python
response = httpx.post(
    f"{AUTH}/v1/oauth/par",
    json={
        "response_type": "code",
        "client_id": CLIENT_ID,
        "redirect_uri": REDIRECT_URI,
        "scope": "openid email",
        "state": state,
        "nonce": nonce,
        "code_challenge": code_challenge,
        "code_challenge_method": "S256",
        "client_assertion_type": JWT_BEARER,
        "client_assertion": client_assertion(),
    },
)
response.raise_for_status()
```

**Change 2: authenticate the call.** The last two fields do that: `JWT_BEARER` holds the assertion type, and `client_assertion()` returns a short-lived JWT from your identity provider. Delete both lines for a public client, which has no assertion.

**Change 3: stop on errors.** `raise_for_status()` keeps a failed push from redirecting the browser.

**Change 4: store, then redirect.** Save `state`, `nonce`, `code_verifier` and `response.json()["request_uri"]` in the user's session as `par`, and answer the click with a 302 to a two-parameter URL:

```python
def authorize_url(par: dict) -> str:
    query = urlencode({"client_id": CLIENT_ID, "request_uri": par["request_uri"]})
    return f"{AUTH}/oauth/authorize?{query}"
```

The callback check, code exchange and ID token validation (Steps 2 to 4) use the stored `state`, code verifier and `nonce`.